A logistics company is reorganizing teams, and Devraj must change which workspaces one of the organization's federation rules is tied to. He wants to see the current set, attach a new workspace and detach an old one, all from Rust.

The Anthropic Rust SDK nests these operations under the rule, at `client.organization().federation().rules().workspaces()`. Devraj starts with `list(WorkspaceListParams)`, which sends `GET /v1/organizations/federation_rules/{federation_rule_id}/workspaces` and returns `Page<FederationRuleWorkspace>` when awaited. To attach a workspace he calls `add(WorkspaceAddParams)`, a `POST` to that same path, and receives a `FederationRuleWorkspace`. To detach one he calls `remove(WorkspaceRemoveParams)`, which sends `DELETE /v1/organizations/federation_rules/{federation_rule_id}/workspaces/{workspace_id}` and returns `WorkspaceRemoveResponse`. Only the path for `remove` carries a workspace ID as well as the rule ID.